# Code review: listing skills on Claude Platform on AWS

**Change under review:** a shell script that calls the List Skills endpoint (`GET /v1/skills`) was moved to Claude Platform on AWS. The author changed only the host:

```bash
curl https://aws-external-anthropic.$AWS_REGION.api.aws/v1/skills \
    -H 'anthropic-version: 2026-10-21' \
    -H "Authorization: Bearer $ANTHROPIC_API_KEY"
```

**Comment 1: authentication.** The host is right, but the bearer token belongs to the direct Claude API form of the request. On Claude Platform on AWS the request is signed with SigV4, the AWS request-signing scheme. Use `--aws-sigv4` with the service name `aws-external-anthropic`, pass the access key pair through `--user`, and send the session token in `x-amz-security-token`.

**Comment 2: headers.** List Skills takes two optional headers, both strings: `anthropic-version` and `anthropic-workspace-id`. The script already sends the first. The AWS form of the call also carries the second, so add it.

Suggested replacement:

```bash
curl https://aws-external-anthropic.$AWS_REGION.api.aws/v1/skills \
    -H 'anthropic-version: 2026-10-21' \
    --aws-sigv4 "aws:amz:$AWS_REGION:aws-external-anthropic" \
    --user "$AWS_ACCESS_KEY_ID:$AWS_SECRET_ACCESS_KEY" \
    -H "x-amz-security-token: $AWS_SESSION_TOKEN" \
    -H "anthropic-workspace-id: $ANTHROPIC_AWS_WORKSPACE_ID"
```

`$AWS_REGION` occurs twice, in the hostname and in the signing string.

**Comment 3: failures.** Nothing in the script inspects an error body. This endpoint can answer HTTP 400 with either `organization_on_hold` or `claude_code_key_creator_not_member`, and the code arrives in `error.details.error_code`. Please print that value on failure, and keep a fallback message for the general HTTP errors that any method can return.